One pod, two containers: that is the layout a comic-book archive has in mind for its search assistant, with one container renewing the identity token and the other calling the Claude API. The open question is how to pass the token between them.

For Workload Identity Federation with SPIRE on Kubernetes, run spiffe-helper, which fetches and refreshes the JWT-SVID (SPIRE's signed token), as the sidecar. Share an `emptyDir` volume with `medium: Memory` between the two containers. The JWT-SVID is a bearer token, and a memory-backed volume keeps it off the node's disk.

The wiring has three parts. Mount the host's SPIRE Agent socket into the sidecar. Mount the shared volume at `/var/run/secrets/anthropic.com` in both containers. Then set this variable on the application container:

```text
ANTHROPIC_IDENTITY_TOKEN_FILE=/var/run/secrets/anthropic.com/token
```